The initiating-coverage skill in Anthropic's financial-services repository lists six quality standards for its equity research outputs, modeled on leading investment banks (JPMorgan, Goldman Sachs, Morgan Stanley). Outputs are to be comprehensive, meeting all minimum requirements; detailed, with specific data and examples instead of generic statements; quantified, leading with numbers and metrics; cited, with proper sources as clickable hyperlinks; professional, with institutional-quality formatting; and accurate, with all numbers verified and cross-checked.